Where should Zoom Video SDK credentials live when the client is a Flutter app? They belong on the server side, and the backend is the place to generate the JWT token. Joining a session is, in turn, described as a tokenized session join flow. Both the credential rule and that description come from zoom-video-sdk-flutter, a skill in the partner-built Zoom plugin for Claude that is published in the GitHub repository anthropics/knowledge-work-plugins.